**Finding the right Console page for a Managed Agents resource on Claude Platform on AWS**

Setting up Claude Managed Agents involves several resource types, and the Claude Console for Claude Platform on AWS gives each its own page for viewing and managing. Persistent agent memory is handled on **Memory stores**. Cloud sandbox configurations that sessions use are on **Environments**. For session authentication, go to **Credential vaults**, and for webhook endpoints, **Webhooks**. An agent's definition is found on the **Agents** page.